An API key outside the Default workspace changes the link to a session's trace in Claude Managed Agents (beta `managed-agents-2026-04-01`). For such a key, the workspace ID takes the place of the word `default` in the path. Keys in the Default workspace use the address unchanged, with only the session ID, such as `sesn_abc123`, filled in at the end. The trace URL is `https://platform.claude.com/workspaces/default/agents/sessions/<session_id>`.